After a merger, Lucia in IT keeps a spreadsheet of which company email addresses can be brought into the Claude organization and which can find it without being asked. Two string lists in the Claude Compliance API response from `GET /v1/compliance/organizations/{organization_id}/settings` can replace it.

`allowed_invite_domains` holds the email domains allowed for invitations; in Claude Team and Enterprise the admin setting is "Allowed email domains". It is not always a complete boundary, because some Claude Console organizations can invite people from other domains too.

`discoverable_domains` works from the other direction. It lists the email domains whose users can find the organization and then join or ask to join. Administrators set this with "Discoverable" in the list of domains. Lucia should track both, since invitations and discovery are reported separately.